**One-time and Custom frequencies for scheduled tasks**

One-time and Custom are two options in the frequency menu of the New scheduled task dialog in Claude Code on the web. Anthropic added both in Claude Code 2.1.334. With them, a cloud Claude Code task can be set to run a single time or to run on a cron schedule.